To test an integration quickly, developer Noor starts a mock API on the same machine as the self-hosted Agent Proxy, bound to loopback. Requests from her Claude Code session never arrive there.

The Agent Proxy refuses to send session requests to certain addresses:

* loopback addresses on its own machine
* link-local addresses and known cloud metadata addresses
* other special-purpose ranges, including `198.18.0.0/15`
* IPv6 ranges that embed an IPv4 address: NAT64, 6to4, and Teredo

Private address ranges are treated differently. The proxy does connect to them, which lets sessions call hosts inside the company network. Noor can move the mock to an internal host with a private address and allow that host in a Claude Tag bundle, provided her administrators haven't blocked that range.